Priya runs a support chat built on the Claude API in Python. Long conversations outgrow the context limit, so she asks Claude to "summarize everything so far" and restarts from the result. Those summaries read nicely but drop order numbers and unfinished requests.

A structured session memory prompt fits her case. Session memory is a compact summary that replaces the earlier messages so work can continue. The Claude Cookbook recipe "Session memory compaction" (published January 16, 2026, Python, `claude-sonnet-4-6`) defines `SESSION_MEMORY_PROMPT`, which requests six sections inside `<summary-format>` tags:

```
## User Intent
## Completed Work
## Errors & Corrections
## Active Work
## Pending Tasks
## Key References
```

In the full prompt, each heading is followed by instructions on what to record. The prompt also tells Claude to optimize the summary for the assistant's ability to continue working, not for human readability.